The Glovo plugin in the Claude marketplace on claude.com lists two tools under its Tools heading: `search_products` and `render_products_carousel`. Both are named in the listing for Glovo in Claude, the plugin described as helping users find items in their city and get them delivered in minutes.